**`browserExternalPageTools` vs. `disableBrowserExternalNavigation`: same thing?**

No. Both Claude Code settings restrict the Browser pane in the desktop app, but they target different things.

`browserExternalPageTools` is aimed at Claude's tools, and it keeps them off external pages in the pane. `disableBrowserExternalNavigation` is aimed at the pane itself, and it limits the pane to localhost for people and Claude alike.

Choose the first when your goal is to stop Claude's tools from working on outside pages. Choose the second when nobody, human or Claude, should take the pane beyond localhost. Each key works only in managed settings, which your organization deploys, and not in user, project or local settings files.